**What `anthropic_beta_claude_tag_*` resources do on your behalf**

Resources whose names begin with `anthropic_beta_claude_tag_` belong to Anthropic's Terraform provider. Terraform is a tool that manages systems from configuration files, and these resources call the Claude Tag API for you. A change to how Claude behaves in Slack therefore passes through the review that your infrastructure changes already get. The underlying Claude Tag API is in beta, uses the beta header `experimental-claude-tag-2026-10-21`, and is open to Claude Enterprise organizations only.